An investment firm deciding where to begin with AI agents in middle-office operations usually starts with reconciliation, the matching of positions, trades and cash and the follow-up on whatever does not match. Anthropic says so in "The AI Investment Firm", whose wording is "Reconciliation is the usual place to start." The same guide also covers inbox triage, document checks and a pre-market brief as operations use cases.